The `agent.custom_tool_use` branch of a loop following dynamic workflow runs in Claude Managed Agents (beta) does three things in order. It confirms that `evaluated_permission` is `"allow"`, passes `event.name` and `event.input` to a function the developer writes (`call_tool` here), and sends the text back as a `user.custom_tool_result`. Calls with a different `evaluated_permission` are not run and not answered by this branch. Python:

```python
case "agent.custom_tool_use" if event.evaluated_permission == "allow":
    result = call_tool(event.name, event.input)
    client.beta.sessions.events.send(
        session.id,
        events=[{
            "type": "user.custom_tool_result",
            "custom_tool_use_id": event.id,
            "content": [{"type": "text", "text": result}],
        }],
    )
```

The send can be refused with a 400, which the client should log before continuing.